Reproduce is Step 1 of the four-step `/debug` skill in the Engineering plugin of Anthropic's knowledge-work-plugins repository. It has three tasks. The first is to understand the expected behavior versus the actual behavior. The second is to identify the exact steps that reproduce the problem. The third is to determine scope, which the skill frames as two questions: "when did it start? who is affected?"